An auction house catalogs estate sales of several hundred lots, and Claude's descriptions break off around lot 200. Its backend uses Amazon Bedrock (bedrock-runtime), and the developer needs to know which models there can carry on with a cut-off answer.

The feature is Resumable Messages, a beta (`resumption-2026-10-08`) in which a paused turn returns a resumption token that a later request uses to continue. On bedrock-runtime, eleven models have it on the Messages API:

- Claude Fable 5.2, Claude Fable 5.1, Claude Fable 5
- Claude Mythos 5.2, Claude Mythos 5.1
- Claude Opus 5.5, Claude Opus 5, Claude Opus 4.8
- Claude Sonnet 5.5, Claude Sonnet 5
- Claude Haiku 5.5

Two limits apply to all eleven. The calls have to use InvokeModel, since Converse doesn't offer the feature, and it isn't available in AWS GovCloud.